A shift supervisor, tired of assembling the morning numbers by hand, asks for the report to run by itself every night and expects a confirmation that it is set up.

Anthropic's Claude for Manufacturing plugin does not schedule itself. Its morning-plant-pulse skill provides a run that is safe to execute unattended, and the host, the environment the plugin runs in, provides the trigger. The plugin's `shared/scheduling.md` file covers the subject.

Because of that split, the skill tells Claude never to tell a user the report has been scheduled. Calling it an overnight run is accurate; claiming to have scheduled it is not. The supervisor still needs the trigger set up on the host before the report arrives on its own.